`AnthropicLimitedAccess` is the AWS managed IAM policy on Claude Platform on AWS for a principal that runs inference and also uses every Claude Managed Agents action. It contains all the actions in `AnthropicInferenceAccess`. On top of those, it grants all Managed Agents actions, covering agents, sessions, environments, vaults, memory stores, webhooks, and self-hosted environment work. It also includes `AssumeConsole`, the action for opening the Claude Console, but only conditionally.